**How to run a Python Agent SDK session on project settings only**

These steps build a Claude Agent SDK script in Python that works inside one repository and loads that project's shared settings without your personal ones.

1. Import `ClaudeAgentOptions`, `ResultMessage` and `query` from `claude_agent_sdk`, along with `asyncio`.
2. Build the options. `model` picks the model, `max_turns` puts a ceiling on the number of turns, and `cwd` names the working directory. `allowed_tools` pre-approves tools and leaves unlisted tools available.
3. Add `setting_sources=["project"]`. The list names the settings sources to load, out of user, project and local. With only `"project"` in it, user and local settings are skipped.
4. Iterate over `query()` with `async for` inside an async function, and print `message.result` for a `ResultMessage` that is not an error.
5. Start the function with `asyncio.run(main())`.

```python
import asyncio

from claude_agent_sdk import ClaudeAgentOptions, ResultMessage, query

async def main():
    options = ClaudeAgentOptions(
        model="claude-sonnet-5",
        allowed_tools=["Read", "Glob", "Grep"],
        max_turns=8,
        cwd="/path/to/repo",
        setting_sources=["project"],
    )

    async for message in query(
        prompt="Summarize the open TODOs in this repo",
        options=options,
    ):
        if isinstance(message, ResultMessage) and not message.is_error:
            print(message.result)

asyncio.run(main())
```

Set `cwd` to a real project path before running. The summary of that project's open TODOs appears when the result message arrives. A TypeScript port writes the turn cap as `maxTurns` and the source list as `settingSources: ["project" as const]`.